**Turn-scoped reminders: position in a tool loop (beta)**

A turn-scoped reminder is a Claude API system message that clears at the next user message, under the beta header `mid-conversation-system-clear-at-2026-08-21`. During a tool loop it follows the user message that carries the `tool_result` blocks:

```json
[
  {
    "role": "user",
    "content": [
      { "type": "tool_result", "tool_use_id": "toolu_01", "content": "Build succeeded" }
    ]
  },
  {
    "role": "system",
    "clear_at": "next_user_message",
    "content": "Run the linter before you report that a task is done."
  }
]
```

With Claude Sonnet 5.5, don't add one after every tool result. That model can ignore operator instructions and reminders sent in that pattern as a prompt injection.